A lawyer at an energy company feels sure that a supply contract was amended at some point during the dispute period, but no produced document shows it. She wonders whether the timeline will include a likely amendment to complete the story.

Under the /chronology skill in the litigation-legal plugin (anthropics/claude-for-legal, Anthropic's GitHub repository), Claude is told not to invent events. An event that is not in the documents, and not captured as a fact in the matter's `matter.md` file or in the configuration, stays out of the chronology. The "Gaps" section of the working chronology may still call it out as missing. That section lists events one would expect to see documented but does not, with an example such as "contract amendments between 2024-06 and 2025-03 — not produced". Her suspected amendment could appear there rather than as a dated entry.